**Why Claude Code requests differ from one gateway setup to another**

Two gateways serving Claude Code can receive different model IDs, different `anthropic-beta` values, and different request fields, and Claude Code can apply different defaults in each case. A gateway encounters one of three patterns: a client speaking the Amazon Bedrock or Agent Platform format, a client speaking the Anthropic Messages format, or a client signed in to a Claude apps gateway. Which pattern appears comes down to the connection method, meaning how the developer connected Claude Code to the gateway.